**Q: We upgraded to Zod 4. I assumed the TypeScript Agent SDK's `tool()` only handles Zod 3 schemas. Do we have to downgrade?**

No downgrade is needed, because `tool()` supports both Zod 3 and Zod 4. Its `inputSchema` argument is a Zod schema shape, typed `AnyZodRawShape`, that defines the tool's input parameters, for example `{ query: z.string() }`.

That schema also types your handler. The `handler` argument is an async function of the form `(args, extra) => Promise<CallToolResult>` that executes the tool logic, and `args` has the type `InferShape<Schema>`, so its fields follow the schema you wrote:

```typescript
async ({ query }) => {
  return { content: [{ type: "text", text: `Results for: ${query}` }] };
}
```

The second handler parameter, `extra`, is typed `unknown`.